**Where to look when a product-legal skill seems wrong**

A user who finds that a skill's output feels off is told to suspect a position in the practice profile, since that is usually what needs tuning. The user is also told that the output itself will point to the position in question. The practice profile is the configuration written during setup, recording things such as what blocks a launch at that company. This guidance appears in the note that closes the cold-start-interview skill, part of the Product Counsel Plugin (product-legal) in Anthropic's claude-for-legal repository on GitHub.